Do you have to install the AWS CLI to use Claude in Amazon Bedrock on the `bedrock-mantle` endpoint? No. The CLI is an optional aid for managing credentials. The requirement concerns the AWS account, and it applies model by model, because Bedrock defines access criteria separately for each Claude model. An application that will call two Claude models needs the setting enabled for both. That setting is Amazon Bedrock model access.